**Q: We're about to roll out AI coding across engineering, and I've assumed the whole game is picking the right tool. Isn't that what decides whether adoption works?**

Anthropic argues otherwise. Its article "How to scale agentic coding across your engineering organization" draws on work with engineering teams across different industries and concludes that successful adoption depends less on the specific tool and more on how the organization approaches four things: workflow changes, skill development, team dynamics and success measurement. Agentic coding here means tools that understand broader context and carry out multi-step tasks. The article also says that the gap between successful and struggling implementations often comes down to execution, so the way you run the rollout deserves more of your attention than the tool comparison.